**We add new workspaces all the time. Will a Claude API telemetry destination pick them up automatically, or do I have to list each one?**

It depends on the `type` of the destination's `workspaces` field, which says whose spans the OpenTelemetry destination covers.

With `all`, there is no list. The destination covers every workspace of the organization, including the default workspace, archived workspaces and workspaces created later. With `include`, it covers only the workspaces on its list, so a new workspace has to be added. With `exclude`, it covers every workspace except those on its list, and a workspace created later is covered until it is added to that list.

For automatic coverage, choose `all` or `exclude`:

```json
{
  "endpoint_url": "https://gateway.example.com",
  "workspaces": { "type": "all" }
}
```